**Averaging a column of sensor readings with Claude**

Asking for the mean temperature in a very large table of sensor readings yields one number, yet pasting the table into a Claude API prompt bills every row as input. Mounting the file and having Claude calculate in a sandbox keeps the rows out of context and brings back just the result. This setup is the Files API plus code execution. It is the wrong choice for a task with nothing to compute or extract, where the round-trip merely adds tokens, and container time bills hourly beyond a free allowance.